Whether a model's estimated cost in the Claude Agent SDK came from list prices, from a `modelPricing` table, or from no matching table at all can be checked per model on the result message. List pricing shows as `list`, a `modelPricing` table shows as `managed`, and a model ID that neither one matched shows as `unknown`. The value describes the model's most recent request. On Claude Code v2.1.246 and later, it appears as `costBasis` in each `modelUsage` entry.

```typescript
for (const [modelName, usage] of Object.entries(message.modelUsage)) {
  console.log(modelName, usage.costBasis);
}
```